To book a Zoom meeting for a particular date and time, the rest-api skill of the Zoom plugin for Claude posts a body that says when and for how long, then adds a `topic`, an `agenda` and a `settings` object. The timing fields in its "Q1 Planning Meeting" example are these:

```json
"type": 2,
"start_time": "2025-03-15T10:00:00Z",
"duration": 60,
"timezone": "America/New_York",
```

The value `2` in `type` is what makes it a scheduled meeting, and the body goes to `POST https://api.zoom.us/v2/users/me/meetings`.